**Q: When something breaks, the Code Modernization plugin must send the error message along so the maintainers can debug it, yes?**

It doesn't. When a tool call errors or a model call ends a turn, the Code Modernization plugin for Claude Code reads the failure's text on your machine and picks one code from a fixed list, such as python missing, blocked by a permission rule, timed out, file not found or rate limit. Only that code is sent, at most once per kind per session, and only where the plugin is in use or the failing command names it.

If one of the plugin's own scripts raises an error, the telemetry carries the kind of error and the line where it was raised, never the message.